The alts-brief skill in Anthropic's Claude for Financial Advisors plugin states that no alternatives platform outranks another. For a fund that several platforms report, the figure used is settled field by field, in this order:

1. A field only one platform returns comes from that platform.
2. Figures at different as-of dates are lag, and the latest one is used.
3. Figures that agree at the same as-of date are written once and labeled with every platform that gave them.
4. Figures that disagree at the same as-of date are a genuine conflict.

Only the fourth case stops the brief for the advisor.